**Describing Risks and Benefits in a Generated Protocol**

Anthropic's anthropics/healthcare repository on GitHub includes clinical-trial-protocol, a Claude Code skill that drafts preliminary trial protocols for drugs and medical devices. Its Step 2 file, `02-protocol-foundation.md` ("Clinical Protocol Foundation"), divides protocol Section 2.3, Risk/Benefit Assessment, into A. Known Potential Risks, B. Known Potential Benefits, and C. Assessment of Potential Risks and Benefits.

Subsection A opens with immediate risks: 5-10 specific harms arising during or shortly after the intervention. A drug protocol gives common adverse events by frequency and severity with citations, in the style of the skill's sample "Nausea 60-70%, mostly Grade 1-2 (Smith et al., NCT01234567)", along with serious adverse events and organ toxicities with grades. A device protocol gives procedural risks such as infection rates and bleeding, malfunction rates and immediate complications. Study procedures, including blood draws, imaging contrast and biopsies, are also listed.

Long-range risks follow, 3-5 of them. Drugs raise chronic toxicities (cumulative organ damage), immunosuppression, secondary malignancies and reproductive risks. Devices raise chronic foreign body reaction, late device failure and long-term tissue changes. When the intervention is novel, the text acknowledges that some risks are unknown.

Subsection B also separates the near term from the long term, and the skill tells Claude to be realistic about the near term. Immediate benefits are symptom improvement (naming symptoms, magnitude and timeframe), disease control or regression, access to a novel intervention and close monitoring by the study team. The protocol may say "No guarantee of benefit; participants may receive placebo". Long-range benefits are durable response or long-term disease control, better quality of life, less need for other treatments and generalizable knowledge for future patients.

The skill's README states that its output does not constitute FDA or IRB determination or approval.